Much of what is published on the Internet concerns people, so a training set drawn partly from public web information can pick up personal data without anyone seeking it. Learning about language, and how to understand and respond to it, is the only use to which that incidental personal data is put. That limit is Anthropic's stated practice for training Claude, and the company says that it does not actively aim to train its models on personal data.